**Q: What do I need to measure before cutting my Claude API agent's spend?**

Two numbers, both from one eval: pass rate and cost per task. Pass rate is the share of test tasks that the agent gets right. Cost per task is what one complete job costs across all of its turns. The pass rate sets your quality bar, so you can tell whether a cheaper configuration has degraded the agent while cost per task goes down. Build this eval before you optimize anything. In the Claude Cookbook guide "Cost Optimization on the Claude API" (August 9, 2026), the example insurance-claims agent is held to near-100% accuracy while its cost per task is reduced.